Decide first whether structural improvement is welcome. A user who owns a project and wants it touched as little as possible should get a prompt that says nothing about the model owning the code. A team that wants Claude Fable 5.2 to better the structure while carrying out a task should tell it the code is its own, which takes this single ownership sentence:

```text
You are the owner and long-term maintainer of this codebase, and its design is up to you.
```